While filling in a key policy template for a game studio's dialogue-writing tool, a developer reaches the placeholder `<COMPARTMENT_UUID>` and has no idea what value goes there.

The sample key policy for customer-managed encryption keys (CMEK) on Claude Platform on AWS needs the workspace's compartment ID, an identifier that is different from the workspace ID. He can get it in two ways.

In the Claude Console, he opens the Data retention page at `https://platform.claude.com/data-controls/retention`, selects the workspace from the dropdown menu at the top, and copies the **Compartment ID** shown under **Encryption key**. If he would rather fetch it from a script, the Get Workspace endpoint returns the same value in the `compartment_id` field. Either way, that value replaces `<COMPARTMENT_UUID>` in the policy.